**Q: My chunking script converts words to tokens with one constant for every Claude model. Anything wrong with that?**

Yes, the ratio depends on the tokenizer, which is the component that splits text into tokens. Claude's current tokenizer was introduced with Claude Opus 4.7. On it, 1M tokens holds roughly 555k words, or about 2.5M Unicode characters. Models from before that tokenizer fit about 750k words into the same 1M tokens.

A constant calibrated on the older figure will therefore underestimate token counts on the current tokenizer: a 600k-word corpus falls under the older estimate for 1M tokens and over the newer one. For smaller spans, the published figure is that 200k tokens is roughly 150k words. All of these numbers are approximations.